Deciding whether a branch is ready to ship, Jonas, a release manager, always checks the same things: what has changed in the working tree and what a couple of key files say. He wants Claude Code to have all of it in view before giving an opinion.

The command-development skill in Anthropic's plugin-dev plugin describes a context gathering pattern for slash commands, meant for informed decision making:

```markdown
---
allowed-tools: Bash(git:*), Read
---

Context: !`git status`
Files: @file1 @file2

Analyze...
```

The frontmatter allows git commands through Bash, plus `Read`. The body combines two kinds of input. The exclamation mark with backticks is the bash execution syntax, which brings in the output of `git status`, and each `@` is a file reference. Both come before the analysis instruction. Jonas swaps `@file1 @file2` for his own files and writes his question in place of `Analyze...`.